On Linux 5.19+, `IORING_OP_SOCKET` offers a way around a filter rule that covers only the `socket()` syscall. Closing that bypass takes blocking the io_uring syscalls themselves, specifically `io_uring_setup`, `io_uring_enter` and `io_uring_register`. All three are denied alongside `socket(AF_UNIX, ...)`, the call that creates a Unix domain socket, by the seccomp filter that Anthropic Sandbox Runtime (srt) applies to sandboxed commands.